**What does a simple support ticket workflow look like?**

*Could someone sketch a concrete example? I get that a workflow means multiple requests to Claude in an order my code controls, but I can't picture it for tickets.*

Two steps can be enough:

1. The first request asks Claude to sort the ticket into one of three kinds: refund, technical question, or general question.
2. Your code then sends the ticket again in a second request, this time with the prompt and help articles that belong to that kind.

The benefit is separation. Refunds, technical questions, and general questions each get a prompt of their own, so you can edit the refund prompt and the technical replies are left untouched.